Architecture and problem-solving, rather than implementation details, became the focus for engineers at the finance platform Brex, according to an Anthropic article from October 2025. In this way of working, the engineer leaves the driver's seat, reviews the changes that Claude introduces, and sets the vision and direction. Hércules Gimenes of Brex's Product AI team called this "a mindset shift," and he attributed it to Claude Code, the agentic coding solution made by Anthropic.